**Q: New to this. Are Claude Code plugin evals free to run, like local unit tests? And is the dollar figure at the end what I get charged?**

They aren't free. The eval runs that `claude plugin eval` performs, the graders scored by a judge model, and the `claude plugin eval init` command that drafts cases all make real model calls. Those calls use your credentials, with the same authentication and model provider as your everyday Claude Code sessions. Depending on how you pay, they count against your plan's usage limits or show up on your API bill. Treat the dollar figure as an approximation: whenever `claude plugin eval` reports a cost, it is a list-price estimate of those model calls.